**We'd like refused Claude Fable 5.2 requests to land on Claude Opus 4.8 specifically, not on whatever the default is. How do we write that with the Java SDK?**

Name the model with `.fallbacksOfFallbackParams(...)`, which takes a list of `BetaFallbackParam` objects. Server-side refusal fallbacks are a beta feature of the Claude API, so these calls go on the beta `MessageCreateParams.builder()` (package `com.anthropic.models.beta.messages`), along with the beta flag:

```java
.fallbacksOfFallbackParams(List.of(
    BetaFallbackParam.builder().model(Model.CLAUDE_OPUS_4_8).build()))
.addBeta(AnthropicBeta.SERVER_SIDE_FALLBACK_2026_07_01)
```

If you later decide not to pick the models yourself, call `.fallbacksDefault()` together with the same `.addBeta(...)` line. The constant corresponds to the header `server-side-fallback-2026-07-01`, and `AnthropicBeta` comes from `com.anthropic.models.beta`. Fallbacks are opt-in, so a `claude-fable-5-2` request without either call stops on a refusal.